Self-service data analytics for an entire company was one result that Anthropic's case study credits to Cyera's use of Claude. Making the governed data usable took two pieces from the data engineering team: a built-in skill that captures definitions and conventions specific to Cyera, and 40 documented tables arranged by department. Those tables make up Cyera's governed semantic layer on Snowflake.